**I'm writing a thin HTTP client in a language where I won't use an Anthropic SDK. What URL and headers fetch one Claude model's metadata, and what comes back?**

Append the model ID to the Models API path `https://api.anthropic.com/v1/models/` and send two headers, `x-api-key` and `anthropic-version`. Here is the request for Claude Opus 4.8 in curl form, with the key held in an environment variable:

```bash
curl https://api.anthropic.com/v1/models/claude-opus-4-8 \
  -H "x-api-key: $ANTHROPIC_API_KEY" \
  -H "anthropic-version: 2026-10-21"
```

The reply is JSON with `id`, `display_name`, `max_input_tokens` (the context window), `max_tokens` (the maximum output tokens) and a nested `capabilities` object that holds the feature support flags.